`base_url`, a setting stored in a profile of the Claude Platform `ant` CLI, is the second of three candidates for the API host when `--profile` is passed. In the latest version of `ant`, unless a key or token is piped to the command, the order is:

1. `--base-url`, if passed.
2. The profile's `base_url`.
3. `https://api.anthropic.com`, if the profile has none.

`ANTHROPIC_BASE_URL` is ignored in this case.